Status `403` on an organization webhooks request (Claude API, beta) means that the account's role doesn't include the permission the request needs, and the error names that permission. Roles matter for personal keys, service account keys, and `org:admin` access tokens. Listing or getting endpoints takes the `developer` or `admin` organization role. Creating, updating, or deleting endpoints, or replacing a signing secret, takes `admin`.